**Q: For on/off env vars in Claude Code, is it `1`, `true`, or `TRUE`? I never know which.**

Any of those three works. A Claude Code environment variable that switches a behavior on or off treats `1`, `true`, `yes` and `on` as on, and `0`, `false`, `no` and `off` as off. Casing is ignored, so `TRUE`, `Yes` and `Off` are all valid.

Not every variable follows this rule, though. Some look only at whether they are set at all, so any non-empty value, even `0`, turns their behavior on. `DISABLE_TELEMETRY` is one example. You switch those off by unsetting them or giving them an empty value. Each variable's own description states which rule it follows.